**Command syntax for updating an expansion tracker in employment-legal? And is the country required?**

In the employment-legal plugin from Anthropic's claude-for-legal repository, the `expansion-update` skill takes a country name as its argument, in the form `/employment-legal:expansion-update [country name]`. For a Germany project:

```
/employment-legal:expansion-update Germany
```

You can leave the country out:

```
/employment-legal:expansion-update
```

In that case, if multiple trackers exist, the skill asks which country you mean. A tracker here is the file that records the status of one country's international expansion project, and the skill updates it to reflect work done since the last session.